A technical writer has been asked to explain an example business-assistant agent to new teammates, and she wants an overview of its parts before she opens any code. The agent is the Chief of Staff Agent, an example in Anthropic's claude-cookbooks GitHub repository, and it lives in the `claude_agent_sdk/chief_of_staff_agent` directory.

The file she needs is `flow_diagram.md` in that directory, which documents the architecture with two diagrams written in Mermaid. The first is a component graph, declared with `graph TD`, that shows which parts connect to which. The second is a sequence diagram, declared with `sequenceDiagram` under the heading "Expected Agent Communication Flow", that follows one request from the user's command to the final reply. She uses the graph to list the components and the sequence diagram to describe the order in which they are expected to exchange messages.